**Q: One of our members says the plugin marketplace she added a while ago has vanished from Claude Desktop. What would cause that?**

Check **Let members add plugin marketplaces** under **Integrations** on the Claude for Government **Config** page. When on, it lets members add plugin marketplaces and install plugins from them; it is off by default. While it is off, marketplaces that members added earlier are hidden, and that hiding needs Claude Desktop 2.16120.0 or later. The setting itself applies to Claude Desktop 1.37937.0 or later and to Claude Code. In Claude Code, leaving it off also narrows **Plugin sources**: under **Any source**, members install only from marketplaces that the **Approved plugin sources** list allows.